Basic Money, a plugin in the Claude marketplace, names system operator as its maker. Its listing carries the label "Anthropic verified." The plugin itself is described there as converting bank, card and brokerage statements into spreadsheets, with each one checked to add up. The maker credit on the listing is written as "Made by system operator."